# Incident timeline: a Security posture collector stops for three days

A collector copies Security posture activities (type `org_security_control_attestation_updated`) from the Claude Compliance API Activity Feed into a security information and event management (SIEM) system. It has two jobs built on one loop: a frequent run with a 4-hour look-back window, and a daily re-read with a 15-day window. All times are UTC.

**November 2, 01:00.** The daily re-read starts and later completes, so the collector records this start time. Only re-reads that complete get a recorded start.

**November 2, 10:15.** A request still fails after the Compliance API's error-handling retries. The collector ends the run. The 10:20 run reads its whole 4-hour window again, which covers the failed one.

**November 2, 12:00.** The host goes down and both jobs stop.

**November 5, 09:00.** The host returns. The gap exceeds 4 hours, so the frequent run cannot reach all the missed activities; the next daily re-read picks them up. More than a day has passed since the latest recorded start, so that re-read sets `created_at.gte` to 15 days before November 2, 01:00, which is `2026-10-18T01:00:00Z`.

Much of that range is already in the SIEM. The collector skips each activity whose `id` it has stored, a required step because runs overlap.

Cleanup follows the recorded start too. An `id` may be deleted only if it was stored more than 16 days before the latest recorded start. Until the catch-up completes, that cutoff stays at October 17, 01:00.

A collector with no recorded start would instead reach back as far as needed, within the feed's 6-year retention. Once the schedule resumes, the daily 15-day window again catches activities that become queryable up to 14 days after their `created_at`.